**I want to build a panel show in Zoom where several people appear in one custom layout. Can I do that in Camera Mode, or is that what Immersive Mode is for?**

That needs Immersive Mode. In the Zoom Apps SDK Layers API, Immersive Mode covers the entire meeting view, all participants see it, and `drawParticipant` can draw any participant. Camera Mode is narrower: it affects only the user's own camera, and `drawParticipant` there can draw only the user themselves. Everyone still sees the Camera Mode result, but they see it on that one user's video feed.

According to the comparison in the Zoom plugin's Layers API reference (anthropics/knowledge-work-plugins), both modes support `drawImage` and `drawWebView`, so static images and the app's webview are available whichever mode you choose.